A subtitle-review tool on Claude Fable 5.2 rewords earlier messages between requests. Its overnight jobs finish without complaint, while the same code fails when an editor uses it live.

The two paths use different APIs. Editing earlier history invalidates the thinking blocks after the changed point, because Claude Fable 5.2 uses preserved thinking. The Message Batches API, which runs the overnight jobs, drops those blocks. The Messages API, which serves live requests, rejects the request by default.

To have the Messages API drop the blocks as well, the developer can use a beta setting with the `thinking-binding-controls-2026-08-01` header:

```text
thinking.block_binding.prefix_mismatch_behavior = "drop_block"
```

Output tokens should be measured on the tool's own tasks before the team relies on `"drop_block"`. In Anthropic's testing, the model used more output tokens when its earlier thinking was dropped on every turn.